**How large should `max_tokens` be for a compaction summary?**

*Summaries are short, so I gave the compaction call `max_tokens` of 2,000. It keeps coming back empty with `stop_reason` set to `max_tokens`. What number should I use?*

Use 16,000 or more. That is the recommended floor for an on-demand compaction request on the Claude API (beta `compact-2026-09-04`). A summary that gets cut off yields no `compaction` block at all, which matches what you're seeing.

```json
"compaction": {"type": "summarize"},
"max_tokens": 16000
```

Higher effort levels call for more on a streamed request. At `xhigh` effort, set `max_tokens` to 64,000. At `max` effort, set it to the output limit of the model that the conversation runs on.